# How the social-content-engine skill reads Shopify product fields

Anthropic's small-business plugin, published in the GitHub repository anthropics/knowledge-work-plugins, includes a skill called social-content-engine. Its Shopify reference file, `shopify-assets.md`, says that when Shopify is connected, product photos, titles, descriptions and prices flow straight into design fields and captions. According to the reference, this removes the two steps owners abandon on: hunting for a photo, and retyping a price they then get wrong.

The skill has Claude read products and their variants, and it gives each relevant field a job.

| Shopify field | Use in content |
|---|---|
| `title` | Headline slot, caption subject |
| `body_html` | Material for the benefit line |
| `images[].src` | Design image slots |
| `variants[].price` | Price in the caption or a price slot |
| `variants[].compare_at_price` | Basis for a "was / now" claim |
| `variants[].inventory_quantity` | Whether to feature the product at all |
| `tags`, `product_type` | Grouping products into a theme |

Three of these fields come with conditions. For `body_html`, the product description, Claude is told to strip the tags and never paste raw HTML.

The `compare_at_price` field is the only permitted basis for saying "was X, now Y". Claude may make that claim only when the field exists and its value is higher than `price`, and it may not compute a discount percentage that Shopify did not imply.

The `inventory_quantity` field decides which products appear at all. Claude is instructed to skip anything out of stock, along with anything whose inventory is too thin to survive the post working, because featuring a sold-out product leads to customer complaints.